**I'm moving my thread-archiving script to Claude Platform on AWS. I just swap the hostname and keep my `Authorization: Bearer` API key, right?**

No, the authentication changes too. The Claude Platform on AWS example for Archive Session Thread (Managed Agents beta) uses AWS SigV4 request signing rather than a bearer API key. In curl, these options replace the bearer header:

```bash
--aws-sigv4 "aws:amz:$AWS_REGION:aws-external-anthropic" \
--user "$AWS_ACCESS_KEY_ID:$AWS_SECRET_ACCESS_KEY" \
-H "x-amz-security-token: $AWS_SESSION_TOKEN" \
-H "anthropic-workspace-id: $ANTHROPIC_AWS_WORKSPACE_ID"
```

The signing service name is `aws-external-anthropic`. Your AWS access key ID and secret go in `--user`, and the session token travels in `x-amz-security-token`. The last line is also new compared with the Claude API example: it names the workspace through the `anthropic-workspace-id` header.